`GetCallerIdentity` is the only AWS STS or IAM call that Claude Code's sandbox proxy re-signs for a masked AWS credential, unless the access key ID entry's `injectHosts` list contains the host's exact name, such as `sts.us-east-1.amazonaws.com`. The limit exists because other calls can return credentials that the sandbox can't mask. Setting `injectHosts` on that `sandbox.credentials.envVars` entry replaces the default, so the key's other hosts must be kept in the list.